Two accountants sit side by side with similar Macs. One gets new versions of the Claude app without trouble, and the other cannot update it at all. Rosa, on the support desk, has to work out what differs.

The thing to check is where Claude Desktop for macOS is installed. It can live in either of two folders, and the location affects update permissions:

- `~/Applications` is the user's own Applications folder. Users can update from there without administrator privileges.
- `/Applications` is the system Applications folder. Updating there requires administrator access and write permissions to `/Applications`, `Claude.app` and all contained files.

Rosa looks up the location of `Claude.app` on each Mac. If the stuck accountant's copy is in `/Applications`, she checks next whether that person has the administrator access and write permissions it requires.